**Q: How can I see what gets attached to the sessions a deployment creates, and will my credentials come back when Terraform reads it?**

A: Use the read-only `resources` list of the Anthropic Terraform provider's `anthropic_beta_deployment` data source. It holds the resources attached to sessions created from the Claude Managed Agents deployment, in three variants: `file`, `github_repository` and `memory_store`. The list echoes the input minus write-only credentials, so those credentials do not come back in it.

```hcl
data "anthropic_beta_deployment" "example" {
  deployment_id = var.deployment_id
}

output "resources" {
  value = data.anthropic_beta_deployment.example.resources
}
```

Here `deployment_id` is the deployment's unique identifier.